**Q: So here's my mess: the project is nearly finished, the results are clear, and they don't address what I set out to ask. Is there anything in Anthropic's scientific-problem-selection skill for this?**

Look at Strategy 3, Answer Seeking Question, in the Problem Inversion Strategies reference of that skill, which belongs to the Bio-Research plugin. It is intended for end-of-project challenges involving interpretation, framing or application. The premise matches your case: you got an answer, only not to your original question, so you work out what question your data do answer. The reference marks "This doesn't answer my question" as the wrong mindset and replaces it with "What interesting question does this answer?"